**Q: Zoom Component View: event names for audio, video and screen sharing?**

The Component View skill in the partner-built Zoom plugin (anthropics/knowledge-work-plugins) lists two events for each kind of media in the Zoom Meeting SDK Web embedded client, `ZoomMtgEmbedded`.

- Audio has `active-speaker`, which reports the current active speaker, and `audio-statistic-data-change`.
- Video has `video-active-change`, which signals that the video state changed, and `video-statistic-data-change`.
- Screen sharing has `active-share-change` and `share-statistic-data-change`.

The three statistics events share the ending `-statistic-data-change`, prefixed by `audio`, `video` or `share`. You subscribe to any of the six with `client.on()`, and the callback receives a payload:

```javascript
client.on('active-speaker', (payload) => {
  console.log('Active speaker:', payload);
});
```